**Q: Synced Claude Code settings changed or deleted: which compliance event, and what's in it?**

The event is `claude_code_user_settings_updated`, object name `ClaudeCodeUserSettingsUpdated`, in the Compliance API feed at `GET /v1/compliance/activities`. It records that a user's synced Claude Code settings were updated or deleted on Anthropic servers. `keys_written_count` reports how many settings entries were created or updated, and `keys_deleted_count` reports how many entries were removed; both are optional numbers that may be null. The boolean `deleted_all` is true when the user's entire synced settings store was deleted in one request, which lets you tell a full deletion apart from an edit to individual entries.